A recipe-video captioning service lets each customer pick a Claude model. Every few months someone on the team opens a browser, looks up how much each model can take in and write out, and pastes the numbers into a shared wiki that the engineers then copy into code.

The Models API removes that chore. It lets an application query a model's limits and capabilities programmatically, including those of Claude Opus 5, whose Claude API model ID is `claude-opus-5`. The service can make that query itself, for instance at startup, and size its jobs from the answer.

As a point of reference, Claude Opus 5 has a 1M-token context window and a 128K-token max output on the synchronous Messages API, and it takes text and images and returns text. Claude Opus 5 is a legacy model, and fewer hand-copied numbers means less to edit when migrating to Claude Opus 5.6.